The AI Fluency Index is Anthropic's research effort to understand how people get better at working with Claude over time. Its early data came from Chat. The Index was later extended to two more products, Claude Code and Claude Cowork, which brought the total to over 50,000 conversations. Those conversations are examined against 11 behavioral AI fluency indicators, and the findings give organizations a starting point for building their own Claude training.